**The `claude` command: starting a session**

`claude` starts a Claude Code session in the terminal. Change into a project directory first, then run it:

```bash
cd /path/to/your/project
claude
```

Replace `/path/to/your/project` with the path of the project to work on. The Claude Code prompt then appears, and three details are shown above it: the version, the current model and the working directory. On first use, Claude Code also asks the user to log in.